Kofi is writing an onboarding checklist for new engineers at a fintech company. He wants each hire to have Claude working in the terminal under the company's subscription on day one.

The tool is Claude Code, the command line tool for Claude models, and connecting it to a Team or Enterprise plan takes three steps:

1. Confirm that the seat includes Claude Code. This step applies to Enterprise plans only. New and self-serve Enterprise seats include it, while older Enterprise plans require a Chat + Claude Code seat or a Premium seat.
2. Download and install Claude Code, following the installation instructions for the environment in use. Anyone who already has it installed skips this step.
3. Authenticate with the Team or Enterprise account.

If Kofi's company is on the Team plan, his checklist can begin at installation, because every Team seat includes Claude Code.